The AI Contribution Policy of the Model Context Protocol (MCP) project sets the rules for using AI when contributing. It welcomes and encourages AI tools, and it notes that AI assistance has improved many contributions in code generation, bug fixes and feature evolution. The condition is disclosure: any kind of AI assistance, including agents such as Claude Code or Codex, must be disclosed. Trivial changes, like spacing or typo fixes, are exempt. A short list of AI uses in conversations, such as AI-generated comments, stays prohibited even with disclosure.